Who gave a particular share of a member-owned Plugin on the Claude Platform? The answer is the member recorded as the Plugin's `owner`, since shares of such a Plugin are given by its owner. In the beta organization API, the object that represents one of those shares is named `BetaPluginShare`.